Patlytics search is semantic, and its Claude marketplace listing draws a practical consequence from that: a richer description of an invention returns better results. The listing names three things that make a description richer, namely how the invention works, the problem it solves, and its components. A user of the Patlytics connector describes the invention in plain prose.